Ask Claude gives Claude extra context when the person asking is a tenant administrator in Claude for Government. Beyond what every administrator's question carries, Claude receives the names of the tenant administrator's organizations, the tenant's saved settings, and other organizations' settings where they differ from the tenant's. This holds in either view of the admin portal, the organization admin view or the tenant view.